**Can a removed cap come back?**

Restoring a spend cap after lifting it works for one Claude Managed Agents (beta) resource and fails for the other. On a session, the attempt gets status 400, the same status as trying to cap a session that started uncapped. After this Python call, the session stays without a budget:

```python
unbudgeted_session = client.beta.sessions.update(session.id, budget=None)
```

Deployments allow clearing and later resetting. Clear theirs with `budget=None` in Python, `budget: null` in TypeScript, `budget: nil` in Ruby, or `--budget null` in the CLI, all forms of `"budget": null`.